**What MCP prompts do for developers and users**

Prompts in the Model Context Protocol (MCP) move the work of prompt writing from users to server developers. A developer spends time crafting and testing a really good prompt, defines it on the MCP server, and makes it available to anyone who uses that server. Users then get better results without having to become prompt engineering experts themselves.